Gareth supports a web agency's developers, who drop homemade Claude Code plugins into their personal skills folders and into project repositories. Support tickets keep tracing back to these plugins, and asking people to delete the folders hasn't worked.

They are skills-directory plugins: folders that carry a `.claude-plugin/plugin.json` and live in a skills directory instead of coming from a marketplace. Gareth can stop them through `blockedMarketplaces`, the blocklist in Claude Code managed settings, the policy that every machine in the organization reads. He adds a `skills-dir` entry:

```json
{
  "blockedMarketplaces": [
    { "source": "skills-dir" }
  ]
}
```

With this entry in place, skills-directory plugins stop loading from both locations: the user's `~/.claude/skills/` and a project's `.claude/skills/`.